To simplify operations, a car dealership group's developer proposes dropping the nightly export of browser side panel conversations and fetching them on demand. Her test looked safe: she deleted a conversation and the API still returned it.

She tested only one kind. In the Compliance API for Claude Enterprise organizations, Claude in Chrome conversations react differently to user deletion. A local session (one that ran on the user's machine, `product_surface` `claude_in_chrome`) is not removed, once captured, when the user deletes the conversation or the scheduled shortcut that started it. A conversation that ran as a remote session (Cowork in the cloud, `cowork_remote`) or as a chat in the unified Claude experience is different: after the user deletes it, the API no longer returns its message content.

Retention can also remove conversations before anyone asks for them. The export should stay on a regular schedule and cover all three kinds.